Before launch, the team behind a car dealership's financing assistant sketches a dashboard column labelled "can receive delayed lender quotes", one value per conversation. They ask which field to read to fill it in.

The column can't be filled in ahead of time. Their assistant fetches quotes with async tools on Claude Messages API message threads, a beta feature (header `message-threads-2026-08-12` on every request) that keeps a conversation on the server so later requests send only new messages. Some threads don't accept late results, the results of calls that finish after the conversation has moved on, at all. The only signal is the 404 error with code `thread_not_found` on the continue request that sends one, and that error doesn't state its cause.

The workable design is to send the quote, catch the 404, and replay the conversation from the team's own copy in a new create request that includes the quote.